Combinations, modifications and user supply of accused features are standard US carve-outs from a patent indemnity, but how they interact with EU patent law and the Unified Patent Court (UPC) is still developing. That assessment belongs to the `/ip-clause-review` skill in Anthropic's claude-for-legal repository, whose jurisdiction note step has Claude flag an agreement when it implicates patent indemnity exclusions.